"Does it actually make our answers worse?" asks the product owner of a home-repair advice app, after learning that the app's code edits conversation history sent to the Claude Messages API. Under preserved thinking, those edits invalidate `thinking` blocks, which hold only while the `system` prompt, `tools`, and earlier messages are unchanged.

The repository contains an eval, meaning a scored test set, so the question can be answered with data. When a project has an eval, `/claude-api preserved-thinking-migration` (a subcommand of the `claude-api` skill in Claude Code) adds a comparison to its usual work. It sets scores and token usage with dropped `thinking` blocks beside scores and token usage without them.

The comparison depends on the eval being there. The subcommand's test requests and replays are real and billed, and it asks permission before sending them.